**A system prompt that mentions `$HOME`**

Shell syntax inside a prompt should reach the Claude API unchanged, but an unquoted heredoc lets the shell expand it before Anthropic's `ant` CLI reads the body. Quoting the delimiter, as in `<<'YAML'`, disables that expansion for every field up to the closing `YAML`. The example creates a beta Managed Agent with no web access:

```sh
ant beta:agents create <<'YAML'
name: Shell Tutor
model: claude-opus-5-6
system: |
  Explain variables such as $HOME to beginners.
tools:
  - type: agent_toolset_20260401
    default_config: {permission_policy: {type: auto}}
    configs:
      - {name: web_fetch, enabled: false}
      - {name: web_search, enabled: false}
YAML
```